A Claude Tag channel rule with a self-hosted environment carries a security risk because it matches Slack channels by name. Whoever can create or rename a channel can give it a matching name, after which Claude's new sessions there can start on your runners. Pick an environment that would be safe for any channel the rule covers; for a rule applying to all workspaces, that includes channels in every connected workspace. Run each session in its own fresh container or VM to keep one channel's sessions away from another's transcripts and memory.